Filtering by user or organization is possible on the Claude Enterprise Compliance API remote session list but not on its local counterpart, which spans all linked organizations the key can read and holds metadata only. A creation window is set with the lower bounds `created_at.gt` or `created_at.gte` and the upper bounds `created_at.lt` or `created_at.lte`, written in RFC 3339 with a UTC offset. An upper bound at or before the lower one triggers 400 Bad Request, except that equal values are valid for `gte` with `lte`. The endpoint is `GET /v1/compliance/apps/sessions/local`.